Claude 101, the Claude Academy course about Anthropic's AI assistant Claude, is meant for learners wherever they are starting from. It welcomes three kinds of people in particular: those who have never tried AI, those who are just getting started and want to know how it can help with their work, and those who have used Claude for a while but feel they are only scratching the surface.